`cost_usd` has two possible origins in the `/claude-api build-eval` workflow, and the eval runner is neither of them. When the full report viewer is on disk, the viewer derives the figure. Otherwise it is worked out at reporting time from current model prices, with cache writes charged at 1.25× the input price. The full viewer has a built-in price table; a model that the table lacks needs its rates added to the eval's `_state.json` in this shape:

```
prices: {model_id: {in, out}}
```